A tooling developer at a design agency is writing a Terraform module that summarizes the network setup of cloud environments. She needs to know how many kinds of network policy her summary has to handle.

There are two. In the Anthropic Terraform provider (public beta), the `anthropic_beta_environment` data source describes a cloud environment's network configuration policy under `config.cloud.networking`, and its policy types are `limited` and `unrestricted`. Both are read-only nested attributes. The `limited` type has fields of its own: `allowed_hosts`, `allow_mcp_servers` and `allow_package_managers`. The nested schema for `unrestricted` lists no attributes, so her module has nothing further to print for that type.

```hcl
variable "environment_id" {
  type = string
}

data "anthropic_beta_environment" "summary" {
  environment_id = var.environment_id
}

output "networking" {
  value = data.anthropic_beta_environment.summary.config.cloud.networking
}
```